In the close-management skill of Anthropic's finance plugin, the typical 5-day close calendar numbers days as T+N, counting business days after month-end. T+3 belongs to the accounting team and consolidation, who cover balance sheet reconciliations, intercompany reconciliation, eliminations, the preliminary trial balance and preliminary flux (variance) analysis. T+4 belongs to tax, the controller and FP&A (financial planning and analysis), who cover the tax provision, equity roll-forward, draft financial statements, detailed flux analysis and management review.